Paying for roughly 5–10 times as many output tokens needs evidence that the answers improve. That multiple is what Anthropic saw on Claude Opus 5.5 when one prompt moved up from `xhigh` to the top level of token spend; other prompts and models will differ. A developer considering the move for, say, a planning route should measure first and switch only if a gain shows up. The level to hold back until then is the Claude API's `max` effort.